**One command at a time for a strained host**

If a build server struggles because an agent launched a test run, an install and a lint job simultaneously, the cause may be the model's habit of running independent work concurrently. Claude's latest models do this with bash commands, to the point that system performance can become a bottleneck. The remedy lives in the prompt, which can ask for sequential operations with short pauses between steps:

```text
Execute operations sequentially with brief pauses between each step to ensure stability.
```

This is Anthropic's sample prompt for reducing parallel execution of tool calls.